**What a per-task figure like $0.142 includes**

Two parties' tokens make up the price, the agent's and the simulated customer's, both at list prices, while grading is excluded. The customer side was Claude Haiku 4.5, and the unbilled judge was Claude Sonnet 5. A figure such as $0.142 USD for Claude Opus 5 at default effort describes an earlier model generation, as do the Claude Sonnet 5 agent results. These conventions apply to Anthropic's runs of the 114 tau2-bench retail tasks, made through the public harness and the Claude API.